The office manager of a design agency doubles as its software administrator. The owner has asked for a file showing what the agency's use of Claude in PowerPoint and Word costs, and she has been guessing from memory and a few hallway conversations.

A downloadable report already exists. For spend tracking of Claude for M365, the add-ins for Excel, PowerPoint, Word, and Outlook, administrators download CSV exports of Team and Enterprise plan usage from the usage analytics dashboard in the admin console. The agency is on a Team plan, so she can open that dashboard, generate a report, and download it. The support article "View usage analytics for Team and Enterprise plans" gives the steps.

The export applies because her designers sign in with their Claude accounts directly. With a third-party platform such as Microsoft Foundry, spend appears in the cloud provider's billing console instead.